After clicking Connect to save a Datadog connector in Claude Tag, an admin can check whether it is working by asking Claude what it has access to. The check belongs in a new thread, in a channel where the connector is turned on:

```text
@Claude what can you access from this channel?
```

If the list that comes back includes Datadog, the Datadog connector is live.